"How Anthropic's Growth Marketing team cut ad creation time from 30 minutes to 30 seconds with Claude Code" is an article that Anthropic published on January 26, 2026. Its subject is Austin Lau, a growth marketer at Anthropic, who went from never having opened a terminal to building Figma plugins and automated ad generation workflows with Claude Code. According to the article, he built these tools without writing a single line of code.